A security engineer at a publishing house proposes a simple rule for the new Claude rollout: make people click approve before Claude does anything at all. The admin deploying Claude Desktop on 3P (the desktop app running on the company's own third-party cloud provider) has reason to push back.

When users must approve every action, they may start approving without reading. The better exercise is to decide which actions need a prompt. In Claude Desktop on 3P this comes down to permission modes, and three decisions belong on the agenda:

- Auto mode, which new Code sessions normally start in unless it's turned off
- Bypass permissions mode
- Which tools always ask

Admins should agree on these with the security team before rollout. Any setting that users shouldn't change has to be delivered from the Enterprise Admin Console, an MDM profile, or a bootstrap server.